An AWS blog post titled "Introducing Claude Sonnet 4.5 in Amazon Bedrock" is further reading for developers who use Claude on Bedrock, including those working with the `bedrock-runtime` endpoint and its `InvokeModel` and `Converse` APIs. As the title indicates, its subject is the Claude Sonnet 4.5 model on Amazon Bedrock. AWS published it at https://aws.amazon.com/blogs/aws/introducing-claude-sonnet-4-5-in-amazon-bedrock-anthropics-most-intelligent-model-best-for-coding-and-complex-agents/.